**Can one fixed sleep cover both `429` and `503` when my batch job updates project tags through the Claude Admin API?**

No, the two statuses call for different handling. A `429` response carries a `retry-after` header, and its value is a number of seconds. Your job should wait that long before it sends the request again, so read the header instead of hard-coding a delay. A `503` response has a simpler rule: send the request again.

That rule covers writes too. When a `POST` request gets a `503`, the change might already be in place, and repeating the request leaves the same result. Project tags are in beta, so each retry needs the beta header `ce-project-tags-2026-10-09`, just like the first attempt.